**Storing Managed Agents vault secrets on AWS**

A team that hosts Claude Managed Agents itself and uses AWS Secrets Manager can keep vault credential secrets there, leaving only references in the server's database. The server needs to know the region, for example `us-east-1`, and a name prefix set aside for it, for example `cma-server/prod/`. Those values go in `region` and `prefix` under `secret_store` in the settings file, and the type that selects the AWS service is `aws_secrets_manager`.

```yaml
secret_store:
  type: aws_secrets_manager
  region: us-east-1
  prefix: cma-server/prod/
```